Marking a test as passing requires evidence in riv2025-long-horizon-coding-agent-demo, the archived autonomous coding agent demo from Anthropic. The agent must first Read a screenshot file, and for a backend test it reads a `-result.txt` file instead. Even then, the record of passing and failing tests, kept as `tests.json` at the generated app's root, can be changed with the Edit tool alone, since modification through bash is blocked. The check on test results is implemented in `src/security.py` as `_validate_test_result_modification()`.